# Briefing: How the Anthropic Rust SDK Leaves Room to Grow

**Subject.** The rules in the anthropic-sdk-rust CLAUDE.md that let the crate and the Claude API gain things without breaking callers.

**What is public.** Anything with a public path from the crate root is public, so new items begin as `pub(crate)`. Types from another crate join the public API only on purpose, since they tie the SDK's major version to that crate's.

**New fields and variants.** Public structs and enums are either `#[non_exhaustive]` or have private fields, which means a new field, variant or enum value is no break. A value that an enum or union doesn't know is kept in `Unknown`, or in `Other` where the spec allows any text.

**New error codes.** Generated code picks an error by HTTP status and, where the spec declares codes, by code. When a code is unknown to the SDK version, the error for the status is used. Adding an error for a status or code means changing the spec, not writing it by hand.

**New parameters.** Each method takes a single argument, its params, so an optional parameter can be added later. That argument is `impl IntoParams<Params>`, or `Params` or `impl Into<Params>` for a non-JSON body such as an upload.

**Newly required fields.** A reply is checked when read, because a plain field can't say that nothing came. When the spec makes a field required on a type that is already released, the field goes in `kept_optional`. Helpers add no checks of their own, and a long-running one reads leniently.

**Deprecation.** It is written as:

```rust
#[deprecated(note = "use …")]
```